Curious about how a browser page could steer his agent when he never gave it an API key, a developer of a board-game rules assistant wonders whether he has missed a setup step and needs to paste credentials somewhere.

He doesn't. He opened the page with `ant beta:sessions connect` and the `--web` flag (`ant` CLI 1.32.0 or later):

```bash
ant beta:sessions connect sesn_011CZkZAtmR3yMPDzynEDxu7 --web
```

In this mode his credentials never leave the CLI. The Claude Console session viewer in the browser sends requests only to the local `ant` process, and that process makes the API requests. When he sends a message to the Claude Managed Agents session or allows a tool call from the page, the request goes to `ant` on `127.0.0.1` first. The page therefore depends on that local server, which runs until he presses Ctrl+C.